Claude Security, Anthropic's hosted scheduled scanning for GitHub repositories, bills scans on consumption at Claude Mythos 5 rates, the model the scans run on. Using it requires Extra Usage with a spend limit set. Because of the consumption billing, Anthropic's AI-native SDLC playbook (August 21, 2026) advises that the spend limit should match the size and number of repositories being scanned.